**Inference hooks**

Inference hooks point Claude at an organization's AI security server. Each governed prompt across claude.ai, Cowork, and Claude Code is held until the server returns an allow or deny verdict, and that verdict comes before inference proceeds. Requests to the server are signed, failure handling is configurable, and every denial is recorded in the compliance Activity Feed. The feature has been in beta for Claude Enterprise organizations since August 5, 2026.